**When the error's index doesn't match your array**

The position named in the Claude API's "bound to a different conversation" 400 error can be lower than the thinking block's index in your `messages` array. This happens when the history holds `role: "system"` messages or consecutive messages of one role. For a location that maps exactly onto the request you sent, send the `thinking-binding-controls-2026-08-01` beta header with `prefix_mismatch_behavior: "drop_block"` and read the `input_transformations` entries. A value like `messages.1.content.0` sits in each entry's `path`.